A developer at a game studio builds a handover tool that gathers the cloud conversations of a five-person team. She downloads everyone's sessions and discards most of them in her own code.

The Compliance API for Claude Enterprise can narrow the list for her. The remote session list, `GET /v1/compliance/apps/sessions/remote`, accepts 1–10 `user_ids[]` values, and the IDs come from the List organization users endpoint. Five teammates fit in one filter.

The filter matches the session's owning user, and that has a consequence. A session is owned by either a user or an agent, and agent-owned sessions are excluded whenever `user_ids[]` is set. This includes agent-owned Claude Tag sessions, such as one started by a Slack mention. To see those sessions, she sends a request without `user_ids[]`.